Idle sandboxes need time to save their memory store files before the new stack stops in a Docker Compose redeploy of an older self-hosted Claude Managed Agents release. The default wait is 2 minutes, calculated by adding 1 minute to `CMA_SANDBOX_MAX_IDLE` from the new `.env`. Ahead of that wait, make sure the `0` in `.env` that disables idle cleanup takes effect. A shell value would win over it, so run `unset CMA_SANDBOX_WORKSPACE_KEEP`.